**Q: My MCP server ships as a package that people install and run locally. Do I put the install instructions in an MCP Server Card?**

No. An MCP Server Card, the static discovery document chartered by SEP-2127 (a Final, Extensions Track proposal for the Model Context Protocol, created 2026-01-21), describes remote MCP connectivity only. It tells a client about a server it can reach over the network.

Locally installable packages and their runtime configuration belong in the MCP Registry's `server.json`, the separate format that describes registry entries. The Registry owns that schema. The Server Card extension deliberately does not define a `Server` superset of it, and it has no package-installation types. For a package that users install and run themselves, `server.json` is the format to use.